Anthropic's code execution tool gives Claude a sandboxed container run by Anthropic, whereas the bash tool in the Claude API sends commands to a local bash session that the developer's application owns. An application that enables both tools hands Claude two separate execution environments with no shared state. Files or variables created in one are missing from the other. The recommended handling is to prompt Claude so that it distinguishes the local session from the sandboxed container.